# How to make Claude exit early on unusable input (Python SDK)

When a record is corrupted, a call to the Claude API can still produce a long response about why the task can't be done, and those output tokens are billed. A sentinel, meaning an agreed marker string that signals "I can't proceed", removes that cost when it is paired with a stop sequence.

1. Choose a marker, such as `<CANNOT_REVIEW>`.
2. Tell the model in the system prompt to emit the marker the moment it detects that it can't continue.
3. Pass the identical string in `stop_sequences`, so that generation halts as soon as it appears.
4. Read `stop_reason` on the response.

In Anthropic's Python SDK, with `MODEL` holding your model ID, `MEMO_SYSTEM` your base system prompt and `bad_input` the user message:

```python
import anthropic

client = anthropic.Anthropic()

r = client.messages.create(
    model=MODEL,
    max_tokens=4096,
    stop_sequences=["<CANNOT_REVIEW>"],
    system=MEMO_SYSTEM + (
        "\n\nIf the claim record is malformed or unparseable, emit the literal "
        "token <CANNOT_REVIEW> immediately and stop."
    ),
    messages=[{"role": "user", "content": bad_input}],
)

if r.stop_reason == "stop_sequence":
    print("sentinel fired, generation halted")
```

A `stop_reason` of `stop_sequence` means that a registered string ended generation. With the sentinel as the only entry in the list, that value tells you the sentinel fired.

The Claude Cookbook cost optimization demo of August 2026, which used Opus as its default model, measured this pattern on a corrupted insurance claim record. Without a sentinel the call generated 2,890 output tokens and cost $0.1281. With `<CANNOT_REVIEW>` registered it generated 13 output tokens and cost $0.0564, a 56% saving.